Skills in the Claude for Small Business plugin update when the user corrects them. For example, tell /invoice-chase that you chase at 15 days, or tell /monday-brief what to lead with, and then ask Claude to add the change to the plugin. Claude shows an updated version, and the user has to save the plugin again at that point. The next run of the skill then uses the change.